**How to plan a multi-agent workflow before building it**

Several decisions are best made before a workflow runs. These steps draw on Anthropic's article "Common workflow patterns for AI agents—and when to use them" (March 5, 2026).

1. **Set a baseline with a single agent.** Once a pattern has been selected, this baseline is how you tell whether the workflow actually helps.

2. **Define failure handling.** Each step needs its own fallback behavior and retry logic.

3. **State latency and cost constraints.** They determine how many agents you can run and how many iterations you can afford.

4. **For parallel agents, design the aggregation strategy first.** Parallel agents work independently and simultaneously, and their outputs must then be combined. Decide before implementation whether you will take the majority vote, average confidence scores, or defer to the most specialized agent. Anthropic's reason is that a clear synthesis plan keeps you from ending up with conflicting outputs that cannot be resolved.

5. **For an evaluator-optimizer loop, confirm that it fits.** In this loop a generator agent produces content and an evaluator agent critiques it for revision. Anthropic says the pattern works when you have clear, measurable quality criteria that an AI evaluator can apply consistently, and when final quality exceeds first-attempt quality by enough to justify the extra tokens and latency.

6. **Write stopping criteria before iterating.** Fix a maximum iteration count and specific quality thresholds. Lacking them, a loop can grow expensive as the evaluator keeps raising minor issues and the generator keeps making tweaks, even though quality has plateaued well before iteration ends.